**When the Brand Voice enforce-voice command finishes, do I get only the copy? I'd love to know why it made certain choices, since I have to defend drafts to my team.**

You get more than the copy. After generating and validating the content, the `/brand-voice:enforce-voice` command in Tribe AI's Brand Voice plugin for Claude Cowork has Claude do three closing things. It presents the content together with a brief explanation of the brand choices it made. It notes any open questions from your guidelines that affect this particular piece. Finally, it offers to refine the content based on your feedback. The brief explanation is the part that addresses your question about why choices were made.